`project_types` is an optional array of strings on the Compliance API activity `design_systems_migration_started`, which records a member starting a migration run that publishes Claude Design projects as claude.ai artifacts. It lists the types of project the migration covers, any of "design_system", "template" and "project". On activities recorded before the field existed, it is empty. An excerpt with other fields omitted:

```json
{
  "type": "design_systems_migration_started",
  "project_types": ["design_system", "template"]
}
```